A meeting brief or page, a rollout timeline, a review brief and a mockup have several traits in common when Claude makes them for the Claude Code team. Each serves a single moment, holds snapshot data rather than live data, is seen by its requester and a few others at that time, and is never maintained. Once someone acts on it, its job is over. In "How the Claude Code team uses Artifacts," Kevin Martin labels this category the ephemeral artifact.